**Q: Does Claude know what time it is right now?**

Not without a tool. Claude might know the current date, but it does not know the exact current time. Claude Academy's course "Claude with Google Cloud's Vertex AI" lists this as a limitation of Claude in general, without tying it to one model version. Note the word "might": even the date isn't guaranteed. Claude has some built-in knowledge about dates and times, yet anything that depends on the precise present moment needs outside help. The course's reminder project supplies that help with a custom tool, one you build yourself, that gives Claude both the current date and the exact time.